After weeks of reminders, everyone at a craft brewery's head office tags Claude chats by department. The developer set a target of zero untagged spend, and the dashboard never reaches it.

Careful tagging can't remove every gap. In the Usage and Cost Analytics API's reports by project and project tag (beta, header `analytics-usage-cost-2026-08-24`), rows with a `null` `tags.claude_apps` value, meaning no chat or session tag, are expected even if the tag is required. Among other usage, they hold:

* Usage from apps where members can't set tags
* Usage that occurred in a project but has no project recorded
* Some usage in a tagged chat or session, because the app didn't send the tag with it
* Part of each claude.ai Research run's cost, even if the chat has a tag

The dashboard should show this as its own line and include it when summing to the total.